A trade journalist writing about AI tools in software teams needs an on-the-record line from a working engineer about how colleagues first reacted to such a tool, with correct attribution.

Austin Ray, Senior Software Engineer at Ramp, is quoted in Anthropic's article "Optimize code performance quickly," dated October 6, 2025: "When we discovered Claude Code, our teams immediately recognized its potential and integrated it into our workflows."

Claude Code is an agentic coding tool that runs in the terminal and integrates with a development environment. The quotation accompanies Anthropic's statement that Ramp uses Claude Code to accelerate delivery across hundreds of services, along with a reported 50% weekly active usage across engineering teams. The journalist should credit the words to Ray, give his title as of that article, and note that Anthropic published them.